The team behind a warehouse inventory tool has a GitHub Actions workflow in its infrastructure repository, ready to manage Claude access for other jobs. The workflow has no admin rights yet, and the lead wants to know where to grant them.

Those rights come from a Workload Identity Federation rule with the `org:admin` scope, created by hand in the Claude Console:

1. Open the Workload identity page at `platform.claude.com/keys/workload-identity`.
2. Select **Connect workload** and create one federation rule for the workflow.
3. Under **Advanced rule options**, set the OAuth scope to `org:admin`.

The rule needs an admin service account as its target. The wizard handles that either by creating a new service account with the Admin organization role or by asking the lead to pick an existing admin service account. The rule should match one exact workload identity, such as the workflow's protected branch.